Having promotional emails cleaned up on a schedule, instead of starting each run by hand, comes with a condition: the computer has to be awake, and Chrome and Claude Desktop must both be open, or the run does not work. The schedule is created in Claude Desktop as a scheduled task. It reuses the cleanup prompt, includes one extra line telling Claude to use Claude in Chrome, and is set to require your computer.